Sending out a demand does not close a personal injury case, and so the chances to save a law firm time continue after that point. That view was expressed by Emre Yamangil, EvenUp's Principal Machine Learning Engineer, in Anthropic's case study on the company. The same case study describes a California firm that, after filing suit, uses EvenUp's AI Drafts product to sharpen arguments into mediation briefs.